Giving a Claude Managed Agents agent a shell, file handling and web access takes one entry that brings eight tools: `bash`, `read`, `write`, `edit`, `glob`, `grep`, `web_fetch` and `web_search`, all under the `always_allow` policy. Narrowing that happens through `default_config` and the per-tool `configs` list. A `bash` entry with `"permission_policy": {"type": "always_ask"}` requires approval for shell commands, and a single tool can be switched off:

```
configs:[{"name":"web_fetch","enabled":false}]
```

The entry that supplies these tools is `{"type": "agent_toolset_20260401"}`.